A network administrator at a university wants to route traffic by campus region using values she can read in her proxy logs. She worries that a name with spaces in the middle, or a blank one, will arrive scrambled.

With the Model Context Protocol (MCP) Streamable HTTP transport, SEP-2243 (created 2026-02-04, Final) mirrors tool parameters marked with `x-mcp-header` into `Mcp-Param-{Name}` headers. Plain ASCII strings go in unencoded, including those whose only spaces are internal:

```
"us-west1"   ->  Mcp-Param-Region: us-west1
"us west 1"  ->  Mcp-Param-Region: us west 1
""           ->  Mcp-Param-Name:   (empty value)
```

An empty string produces a header with an empty value. Her rules can match these directly. Values with leading or trailing spaces, control characters or non-ASCII text are the exception and arrive Base64-encoded. SEP-2243 is a historical record; the current MCP specification is authoritative.